**Glossary: six terms for writing a Claude desktop driver**

These terms belong to the computer toolset, a beta feature of Anthropic's Python and TypeScript SDKs that lets models such as `claude-opus-5-6` see a desktop and use its mouse and keyboard.

**Driver.** The class you supply to operate the desktop. Each computer tool it implements is enabled by default.

**`BetaScreenshotResult`.** The return type shared by `screenshot` and `zoom`. Claude receives it as one image block.

**`BetaComputerCursorPositionResult`.** The return type of `cursor_position`. Claude sees it in the form `X={x},Y={y}`.

**Confirmation.** The short text Claude reads after any other tool runs, for example `Clicked.` after `left_click`. Such a tool can return nothing, or it can return one line of text. A returned line follows the confirmation in a text block of its own.

**`ToolError`.** The exception a driver raises in Python, or throws in TypeScript, to refuse a call it can't run. Its message goes to Claude, which can then send a corrected call. The driver is expected to check the input fields it uses, since the SDK shouldn't be relied on for that check.

**`confirm`.** A callable you pass to the driver's constructor, as `MyDesktop(display, confirm=confirm)` in Python or `new MyDesktop(display, { confirm })` in TypeScript, where `MyDesktop` is your driver class and `display` is your desktop object. It takes a `BetaComputerConfirmContext`. The tool's name is `context.member` (TypeScript: `ctx.member`), and the input is available through `context.input.to_dict()` (TypeScript: `ctx.input`). If the driver implements `type`, `key`, or `hold_key`, leaving `confirm` out makes the constructor raise a configuration error. The exception is a driver whose `configs` turns those tools off.